**Q: New to this, so bear with me. The Spotify Ads API plugin has something called "Spotify Ads API Reference". When is that supposed to come into play?**

Spotify Ads API Reference is a skill included in the Spotify Ads API plugin, which is listed in the Claude plugin marketplace. Its description says it should be used when a user asks for certain kinds of things, and it gives example requests. Among them are "call the Spotify Ads API", "create a Spotify ad campaign", "manage Spotify ads", "pull Spotify ad reports", "set up ad sets or ads" and "upload ad assets". Those examples run from general API calls to campaign setup, reporting and creative uploads.